**Where does the workspace ID go on Google Cloud?**

*On AWS I pass my workspace as a header when I fetch a Managed Agents session resource. We're adding Google Cloud (Anthropic managed) too. Is it a header there as well?*

The Google Cloud (Anthropic managed) example for the beta Get Session Resource endpoint puts the workspace ID in the URL path, together with the project:

```
https://claude.googleapis.com/v1/projects/$ANTHROPIC_GOOGLE_CLOUD_PROJECT/locations/global/workspaces/$ANTHROPIC_GOOGLE_CLOUD_WORKSPACE_ID/invoke/v1/sessions/$SESSION_ID/resources/$RESOURCE_ID
```

Reading left to right: the host is `claude.googleapis.com`, then come the project, the `global` location and the workspace, and after `/invoke` follows the Claude API path `/v1/sessions/$SESSION_ID/resources/$RESOURCE_ID`. That example sends no `anthropic-workspace-id` header, unlike the one for Claude Platform on AWS.